**Questions and answers: editors, hosting and governance in Anthropic's Code Modernization Playbook**

Anthropic's Code Modernization Playbook advises organizations on choosing an agentic coding solution for legacy code. These answers cover what it says about development environments, hosting options and oversight.

**Which development environments does Claude Code work with?**
The playbook says solutions like Claude Code provide integration with popular development environments. It gives three examples: Visual Studio Code, JetBrains IDEs (integrated development environments) and Neovim. The list is introduced with "including," so these are offered as examples.

**Why does the playbook mention both cloud-based and local deployment?**
Having both options, it says, ensures that all organizations can benefit from AI assistance regardless of their security posture or their infrastructure constraints. The point appears under the heading "Running anywhere: flexible deployment."

**Which cloud platforms are named?**
Amazon Bedrock and Google Vertex AI are named as secure cloud enterprise AI deployments. The playbook says that integrating an agentic coding tool with such deployments provides flexibility while maintaining security standards.

**What keeps governance and compliance requirements intact?**
The playbook points to comprehensive audit trails and role-based access controls. It lists both under "Secure by design," alongside the integration with Amazon Bedrock and Google Vertex AI, and says they maintain governance and compliance requirements.